Sofia, a platform engineer at a travel company, wrote a small wrapper that blocks risky tool calls to her Model Context Protocol (MCP) servers while an agent is running. She wants to know where the MCP community discusses putting such decisions into effect.

Two groups are relevant. The MCP Security Interest Group surfaces runtime security decisions, and its shared threat model includes layers for runtime behavior and for interception and enforcement. It lists the Interceptors WG (Working Group) as a related group because interceptors are the primary enforcement point for those decisions. Sofia can describe the threats her wrapper guards against in the `#security-ig` channel on the MCP Contributors Discord, which is open to anyone, and follow the Interceptors WG for the enforcement side of the work.